# How to Write Diagnostic Distractors with k12-check-for-understanding

A distractor is a wrong choice in a multiple-choice item. The `k12-check-for-understanding` skill in Anthropic's anthropics/k12-teacher-skills repository gives Claude this method for writing distractors that tell a math teacher something.

1. **Map errors first.** Before drafting any item, take the errors prioritized in `references/learning-commons-kg.md` and record each error pattern, whether it is a prerequisite gap or on-grade, and the feature the stem (the question text) needs so that a student reasoning that way can show it. This map is internal working and goes in neither output file. The skill warns that a distractor invented after the stem "comes out merely wrong rather than plausible" and discriminates nothing.
2. **Tie each distractor to one error.** Documented errors are preferred. Include at least one prerequisite gap and at least one on-grade confusion, so that responses lead to different next steps.
3. **Work the error on the stem's numbers.** The faulty reasoning must arrive at that very choice. This is checked on the written files under `references/verification.md`.
4. **Test right answers too.** At least one item should let a student reach the correct answer by a faulty method, or expose partial understanding inside a "correct" response. Every item must reveal thinking: multiple-choice distractors each map to a named error, and constructed-response prompts ask outright for explanation, justification or work.
5. **Hide the key.** The correct choice must not stand out by format, length or specificity.
6. **Draft clean.** Stems and choices carry no annotation, symbol, label, bolding or formatting that identifies the key, refers to an error pattern or names a next step. A handout drafted this way can go to students unedited.